"Apply these changes?" is the question a user should see before any data is altered while an ERP invoice or bill is being matched to a TRES ledger transaction. It follows a summary table with five items: Transaction, Invoice/Bill, Payment Account, Fiat alignment and Sync. Anything short of a clear yes means no mutation (write operation) is run. This approval gate is a ground rule that tres-invoice-bill-matching, a skill of the TRES Finance plugin for Claude Code, sets for Claude.